**Q: To move a memory to a different folder in the store, do I have to delete it and recreate it?**

No, one update call does it. In Claude Managed Agents memory stores (beta), `POST /v1/memory_stores/{memory_store_id}/memories/{memory_id}` modifies an existing memory by its ID. It accepts a new `content`, a new `path`, or the two together, and changing `path` is a rename. This Python example relocates the memory `mem` in the store `store` to an archive path:

```python
client.beta.memory_stores.memories.update(
    mem.id,
    memory_store_id=store.id,
    path="/archive/2026_q1_formatting.md",
)
```

If you also want to rewrite the text while moving the entry, pass `content` alongside `path` in the same request.